**Quick one: which Agent option do I choose when starting a session that needs a tunneled MCP server?**

Choose **Create new agent** from the **Agent** dropdown menu, then type a name in the **Name** field. The **Create session** dialog box, opened from the Claude Console's Sessions page (`platform.claude.com/sessions`), can add MCP servers only to a new agent. Selecting an agent that you already have won't let you attach the tunneled server there.

This applies to Claude Managed Agents sessions that use MCP tunnels, a research preview feature that routes traffic to MCP servers in your private network. The Console saves the new agent when you click **Create session** at the end of the dialog box.